**A server that identifies clients a different way**

Ingrid, a platform administrator, is evaluating a partner's service for her developers. The partner says that its login doesn't let apps sign themselves up on the fly and relies on a metadata document for client identity. She fears every developer will need manual setup in Claude Code.

That may not be necessary. The partner's service is an MCP (Model Context Protocol) server that uses a Client ID Metadata Document (CIMD) instead of Dynamic Client Registration, the automatic OAuth setup. Claude Code supports CIMD servers and discovers them automatically.

A fallback exists if automatic discovery fails. Ingrid first registers an OAuth app through the server's developer portal, and the credentials are then provided when adding the server:

```bash
claude mcp add --transport http \
  --client-id your-client-id --client-secret --callback-port 8080 \
  my-server https://mcp.example.com/mcp
```